**I've been reading the Anthropic Rust SDK's contributor agreement, and my understanding is that I'm not promising my code is fit for anything or free of infringement under a warranty. Is that right?**

Yes, with two exceptions. Under section 6 of the Individual Contributor License Agreement v2.2 for the Anthropic SDK for Rust, you provide your Contributions (the original work you submit to Anthropic, PBC) on an "AS IS" basis, without warranties or conditions of any kind, either express or implied. The agreement names title, non-infringement, merchantability and fitness for a particular purpose, and states that the list is "without limitation," so other warranties are excluded too. The disclaimer holds unless applicable law requires otherwise or something different has been agreed to in writing.